A utilization management specialist is called into a meeting halfway through reviewing a request and worries that she will have to start over when she gets back.

The `prior-auth-review-skill` from Anthropic's anthropics/healthcare repository begins each run by checking for incomplete requests and resuming one if it finds it. It then collects the prior authorization (PA) request details, runs Subskill 1 (Intake & Assessment), runs Subskill 2 (Decision & Notification) and outputs the authorization decision package.

Resuming works because progress is saved in waypoint files:

```
waypoints/
├── assessment.json
└── decision.json
```

`assessment.json` holds the consolidated Subskill 1 output, and `decision.json` holds the final decision from Subskill 2. If an incomplete `waypoints/assessment.json` exists, the skill asks "Resume this request? (Y/N)". Answering Y loads the assessment and continues to Subskill 2; answering N archives it and starts a new request.